Luis starts a long migration in Claude Code, goes to lunch, and returns to find it stalled on a permission prompt. He has taken to walking back to his desk every few minutes to check.

The Claude Code setting `inputNeededNotifEnabled` addresses this: it sends a push notification to his phone when a permission prompt or a question is waiting for his input. It is a Boolean, unset by default, and allowed in any settings file.

```json
{
  "inputNeededNotifEnabled": true
}
```

Because Luis runs a local session, the notifications go out only while Remote Control is connected. They follow the value saved to his account, which he saves by changing the **Push when actions required** row in `/config`, visible only with feature-flag fetching on. Mobile push notifications also have setup steps of their own.